**Three of our teams each validate plugin marketplaces from their own pipelines. Does each pipeline get its own 10 per minute?**

No, the limit belongs to the organization. In the Claude Enterprise Plugins API, `validate_repository` and `validate_archive` together allow 10 validations a minute for each organization, so all three pipelines draw from the same allowance whichever endpoint they call. Every validation also counts as a read.

For the keys, either `read:plugins` or `write:plugins` works on both endpoints, which means a pipeline that only validates has no need for write access. A key that carries only `read:org_audit` or `read:compliance_org_data` cannot call them.